**The error "Provider produced inconsistent result after apply"**

A first apply after an upgrade that finishes with "Provider produced inconsistent result after apply" has still made its change, and the following plan comes out clean. One cause is that older 0.1.0 state lacks the newly added attributes while the apply was told to skip refreshing. Omitting `-refresh=false` on that first `apply` is the advice in Anthropic's changelog for moving the Anthropic Terraform provider from 0.1.0 to 0.2.0.